**I maintain Claude clients in three languages and want a test that catches "two credentials configured." Can I assert the same thing everywhere?**

No, because each SDK for API version `2026-10-21` fails at a different moment:

- **C# v13:** setting the second credential throws an `ArgumentException`, so assert on the code that sets it.
- **Java v3:** the builder's `build()` throws an `IllegalStateException` that names the conflicting credentials, so assert on `build()`.
- **Go v2:** `anthropic.NewClient` returns no error, so construction appears to work. Every request the client makes fails with the error instead, which means the test has to make a call.

A construction-only test would pass in Go even though the client is unusable.